Priya built a shopping list that renders inside Claude as an MCP App, an interactive UI added to an MCP server. Her users keep selecting rows by hand and pasting them into a spreadsheet, and they want a real file on their laptop.

The method that fits is `app.downloadFile`, from `@modelcontextprotocol/ext-apps` 1.1.2 or later. It saves a file, such as a CSV file or an image, from the app to the user's device. Priya calls it with the file's contents in the script of a view, which is one rendered instance of her app's UI in Claude. She adds an export button that sends the list as a CSV file, and Claude asks the user to confirm before the download starts. Claude doesn't offer downloads everywhere a view can appear, so she first checks `app.getHostCapabilities()?.downloadFile` after `app.connect()` resolves.